Months of tuning went into the deployment settings that a grocery wholesaler uses to connect Claude to its stock server, and the engineer doesn't want to rewrite them just because the breached link had to be replaced.

Helm values can be kept when replacing a compromised MCP tunnel in Claude Enterprise, unless the old tunnel's banner said "This is a beta tunnel," in which case a new `values.yaml` is required. The edits happen after the Owner creates the new tunnel and before the install:

- `tunnel.id`: change it to the new tunnel's ID.
- `tunnel.domain`: change it to the new tunnel's domain.
- `tunnel.connectTokenSecret`: set it to the Secret of the new connect token.

The engineer then follows the Helm setup with new tokens and a new certificate authority (CA). With Argo CD, the same changes are made in the Application.